`data` and `next_page` are the top-level fields returned when listing Bundles, the named sets of access for Claude in Slack, with the Claude Tag API (beta, Claude Enterprise organizations only). The list is paginated and ordered newest first. Each object in `data` has the seven fields shown here:

```json
{
  "data": [
    {
      "type": "bundle",
      "id": "capp_011CZkZjLP1cWxj5EtMmdgbq",
      "display_name": "Support tools",
      "description": "Issue tracker and the support runbooks repository.",
      "instructions": "Check the support runbooks before you answer a customer question.",
      "created_at": "2026-09-12T08:15:30Z",
      "updated_at": "2026-09-30T13:02:47Z"
    }
  ],
  "next_page": null
}
```